**Choosing examples: what to hold constant and what to vary**

The rule for choosing examples for a Claude prompt is to keep the format and tone the same in every example and vary everything else. An example here is a message Claude might answer paired with the reply you want. The rule exists because Claude can copy anything the examples share. For a review-reply app on Claude Platform, that means consistently short replies in one voice, answering different kinds of reviews.